**Load test button (MCP Inspector web client)**

**Load test** sits beside **Execute Tool** on the Tools tab of the MCP Inspector web client, the graphical tester for Model Context Protocol servers. Pressing it opens a panel that calls the selected tool, or a scenario you paste in, many times and concurrently. The calls travel over that tab's connection to the server. Afterward the panel presents a summary of latency and error rate.